A bot that receives messages with empty content is what results when Message Content Intent is left off. The setting sits under Privileged Gateway Intents on the Bot page of the Discord Developer Portal and is enabled after the application and bot are created. That page also holds Reset Token, the button that produces the bot token and displays it a single time. These steps open the setup of the Discord plugin for Claude Code.